**Effects of the "sessions this API cannot delete" 409**

The 409 "sessions attached to it that this API cannot delete" comes from `DELETE /v1/compliance/apps/projects/{project_id}` in the Claude Compliance API, for projects in the new projects experience. A request that ends with this error deleted nothing. It also restores nothing: sessions that an earlier request for the project removed stay deleted. Sending the delete again yields the same response until the underlying cause, such as a thread connected to the owner's computer, has been removed.